# Decision Guide: PostToolUse Hooks for Python, Go and Rust Code

These questions follow the detection rules of the claude-automation-recommender skill from the claude-code-setup plugin. Each answer names a PostToolUse hook, a command that Claude Code runs automatically on that event.

**Is Ruff set up?** If `ruff.toml` exists, or `pyproject.toml` contains `[tool.ruff]`, the skill recommends a Ruff hook that lints and formats.

**Is Black or isort set up?** A `pyproject.toml` with black/isort, a `.black` file or `setup.cfg` leads to a hook that formats Python files with Black/isort.

**Is there a Python type checker?** Finding `mypy.ini`, `pyrightconfig.json` or a `pyproject.toml` with mypy leads to a mypy/pyright hook for catching type errors. Where TypeScript code brings a `tsconfig.json`, the equivalent hook runs `tsc --noEmit`.

**Are there tests?** The skill recognizes pytest from `pytest.ini` or a `pyproject.toml` with pytest, and Python test files from `tests/` or `test_*.py`. Its recommended hook runs pytest on changed files for immediate feedback. For JavaScript or TypeScript, Jest is recognized from `jest.config.js` or `jest` in package.json, test files from `__tests__/`, `*.test.ts` or `*.spec.ts`, and the hook runs related tests after an edit.

**Is there a `go.mod`?** The recommendation is a hook that runs gofmt, giving standard Go formatting.

**Is there a `Cargo.toml`?** The recommendation is a hook that runs rustfmt, giving standard Rust formatting.